The manager of a coworking space is writing the monthly member newsletter and wants to mention a tool that turns work made in Claude into shareable web pages. Her members range from a tutor to a property broker, so she needs to know who the tool is meant for.

The tool is Send, a plugin in the Claude marketplace that publishes HTML created in Claude as a sharable link. Its listing names seven groups of intended users:

1. Sales and sales engineers
2. Founders
3. Consultants
4. Agencies
5. Educators
6. Real estate professionals
7. Creators

The tutor falls under educators and the broker under real estate. Each group has its own line of example tasks in the listing, such as lesson plans for educators and purchase agreements for real estate, which she can quote for the matching members.